Customer-managed encryption keys, HIPAA configurations and Access Transparency each ruled out one Claude Enterprise feature as of September 10, 2026. Organizations with zero data retention faced a narrower limit, since the feature was unavailable to them for Claude Code. Anthropic listed these restrictions as current when it announced the beta of smart reports, which show the work getting done with Claude and what it costs.